After narrowing company-wide Claude caps to one model with a single argument, a developer of a chemistry flashcard app tries the same argument on the call for her team's workspace. It isn't supported there. In the Rate Limits API, only `/v1/organizations/rate_limits` accepts `model`; `/v1/organizations/workspaces/{workspace_id}/rate_limits` doesn't. For a workspace, the Python code can list the entries and check each `models` list, which holds every model ID and alias in that group:

```python
import anthropic

client = anthropic.Anthropic()

for entry in client.organization.workspaces.rate_limits.list(
    "wrkspc_01JwQvzr7rXLA5AGx3HKfFUJ"
):
    if entry.models and "claude-opus-5-6" in entry.models:
        for limit in entry.limits:
            print(f"{limit.type}: {limit.value}")
```

Empty output means that the workspace has no override for the group and inherits the organization's limits. Both endpoints need Admin API credentials.